Every time Noor, a platform engineer, gives Claude a task in Slack, she opens her message by asking it to install the same command-line tools her whole team needs. She would like them to be there already.

Claude Tag, Anthropic's Slack app, handles this with a setup script. An admin sets the script on the environment that the channel's sessions run on, and whatever it installs is in place when each session in the channel starts. Noor should send her admin the list of shared tools and drop the preamble from her messages.

One of her repositories also needs its own dependencies installed. Setup that belongs to a single repository goes elsewhere: she writes it as install steps in that repository's `CLAUDE.md`, which loads after Claude clones the repository.